Admin commands aimed at `http://127.0.0.1:8400` go nowhere on the workstation of a public library's developer. She has just started the old server of self-hosted Claude Managed Agents on Kubernetes after restoring a backup, and she needs to fix the records of the catalog agents.

A port forward connects local port 8400 to the server. `$server` holds the name of the server's Deployment:

```bash
server=$(kubectl -n cma-server get deployment -l anthropic.com/role=server -o jsonpath='{.items[*].metadata.name}')
kubectl -n cma-server port-forward --address 127.0.0.1 svc/$server 8400:8400
```

The forwarding command has to keep running, so that terminal stays occupied. She opens a second terminal, points her client at the server there, and uses it for the remaining restore steps, including repeating later changes and running `cma-server-admin` to list, revoke, or create environment keys.